**The "No organization" label on the Admins page**

**No organization** is the label that the Admins page of the Claude for Government tenant admin portal shows for a tenant administrator who belongs to no organization. This state is allowed, because a tenant administrator needs neither organization membership nor a seat. It has one limit: an administrator in this state can't use Claude until they join an organization.